The design-decisions artifact described in Kevin Martin's December 16, 2026 article "How the Claude Code team uses Artifacts" was a single artifact (something Claude makes for a user) holding every design decision for a planned build. An engineer on the team had asked Claude for it, and each decision came with a description, a diagram, an example, and Claude's recommendation with supporting evidence. According to Martin, the engineer kept the format as a skill they can rerun. He offers this as an example of saving part of an ephemeral, or short-lived, artifact before discarding it.